Every January, a nonprofit's Ruby app generates thousands of donation receipts in a background job. Staff start it by asking an assistant, then stare at a spinner for minutes. The developer has seen builder classes in other languages' examples and wonders which Ruby classes he needs to make the assistant respond sooner.

With async tools on the Claude Messages API, the Ruby SDK takes plain hashes and strings. The app declares the wait tool in `tools`, answers the slow call right away with `status: "running"`, and sends a second `tool_result` for that call when the receipts exist.

```ruby
client = Anthropic::Client.new(max_retries: 10)

wait_tool = {type: "wait_20261101", name: "wait", max_wait_seconds: 600}

first = {type: "tool_result", tool_use_id: id,
         content: "Started the receipts. Still running.", status: "running"}
```

The 10 retries guard the loop against a short API overload. Leave `is_error` out of any hash that has `status`, since one block can't carry both.